An appliance maker's help desk feeds Claude both PDF manuals and plain-text service notes. Elias, who maintains the tool, wants to show technicians where each answer came from, but his display code only handles page references and fails on the notes.

Each `text` block in a response from the beta Claude Messages API (`POST /v1/messages`) has a `citations` field, an array of citations supporting the text, or null. The citation type depends on the kind of document being cited:

- A PDF yields `page_location`.
- Plain text yields `char_location`.
- A content document yields `content_block_location`.

Citation objects also exist for web search results (`BetaCitationsWebSearchResultLocation`) and search results (`BetaCitationSearchResultLocation`). Elias should guard against null, then handle `page_location` for the manuals and `char_location` for the service notes.